HTTP status 409 has a single endpoint-specific code when deleting a Claude Tag Bundle credential with `DELETE /v1/organizations/claude_tag/bundles/{bundle_id}/credentials/{credential_id}`; the other listed codes use 400 or 403. For this beta Claude API endpoint, named Delete Bundle Credential, the 409 value that appears in `error.details.error_code` is `slack_channel_set_up_settings_conflict`.